**Q: Our decks are full of embedded charts that go stale, and mistakes slip through before we send them out. Is there anything for presentations in Claude for Financial Services?**

Yes, the financial-analysis plugin in Anthropic's Claude for Financial Services repository includes presentation skills for both problems. For stale content, deck-refresh re-links and refreshes embedded charts and tables across a deck. For mistakes, ib-check-deck runs QC on presentations, looking for errors and consistency problems. Neither skill has a slash command.

A third skill, ppt-template-creator, does have one: `/ppt-template`. It creates reusable PPT template skills, and it is how you teach Claude your firm's branded PowerPoint layouts.